**Cost review worksheet: a PHP product-description generator**

*Workload.* A PHP application sends catalog items to Claude and stores the descriptions that come back. Nobody waits on the result, and every request opens with the same long style guide. The team worked through its spending with the `claude-api` skill, an open-source Agent Skill that gives Claude up-to-date reference material on the Claude API.

**Line 1: Which surface?** The skill documents two Anthropic surfaces, the Messages API and Claude Managed Agents (beta). The Messages API is the primary one. It is the home of batch processing and prompt caching, along with single requests, streaming chat, tool use, and structured outputs. Both cost levers below therefore sit on the surface that this application already uses.

**Line 2: Can the work run offline?** Yes. Batch processing runs offline at 50 percent cost, and the skill includes guidance on it.

**Line 3: Is the repeated style guide cached well?** The skill's prompt caching guidance has three parts, and each one became a question:
- Prefix-stability design: does the opening part of the prompt stay the same between requests?
- Breakpoint placement: where do the cache breakpoints go?
- Silent-invalidator audit: is anything invalidating the cache without the team noticing?

**Line 4: Is the model choice still right?** The skill carries current model IDs, context window sizes, and pricing, so the comparison uses up-to-date numbers. If the team settles on a newer Claude model, this subcommand walks through the move step by step:

```text
/claude-api migrate
```

Its guidance includes breaking changes and behavior shifts, which the team will read before changing the model ID.

*Actions.* Move the job to batch processing, audit the prompt prefix, and schedule the model comparison.